While debugging with Claude Code, a data engineer named Rafael realizes that the project has an unwritten rule: nobody edits the `generated/` folder. He usually jots such things on a sticky note to record later, and the notes usually get lost.

He can save the rule without leaving the session by adding it to `CLAUDE.md`, the markdown file that Claude Code reads automatically at the start of every session. There are two ways to do it. Opening `/memory` lets him edit the file directly. Alternatively, he can ask Claude to "remember" the rule:

```
Remember: do not edit generated/.
```

Claude then appends the rule to the right `CLAUDE.md` for him. If it lands in the project-root file, committing that file to git passes the rule on to the rest of his team.